**`.claude/claude-security-guidance.md`**

`.claude/claude-security-guidance.md` is a project file that customizes the model-backed reviews (end-of-turn and commit) of Claude Code's security-guidance plugin. Describe your threat model and review checklist in it using plain language:

```markdown
# Security guidance for this repo

- All routes under `/admin` must call `require_role("admin")` before any database read.
```

The reviews load the file as additional context alongside the built-in vulnerability checklist. It is additive only, so a rule telling the reviewer to ignore a vulnerability class does not suppress those findings.